**What the optional `budget` field enforces**

`budget` is an optional field supplied when a Claude Managed Agents (beta) session is created, and it puts a hard ceiling on spend. The platform keeps a running total of what the session consumes at public list rates, called list cost. When that total reaches the ceiling, no new model requests are issued. A request that is already in flight is allowed to finish, so the final list cost can end up a fraction above the budget.